# Servers still down or unreachable after an upgrade

A developer at a language-tutoring startup scaled the servers to zero, upgraded self-hosted Claude Managed Agents on Kubernetes, and found that no server came back. A colleague on another cluster has running servers but can't reach them through the local tunnel on her laptop.

Each symptom matches a known condition of the upgrade. In a deployment that uses autoscaling, the usual server chart command doesn't start stopped servers:

```bash
helm upgrade cma-server kubernetes/server/chart --namespace cma-server -f cma-server-values.yaml --wait
```

Autoscaled servers have their own two-step procedure for starting again, and the first developer needs to follow it.

The colleague's tunnel is a `kubectl port-forward` command. Anyone who reaches the server that way has to restart the command as the last step of starting the new release, after both the server chart and the sandbox chart have been upgraded.